**Validating AI competency with real-world assessments**

To confirm that staff are competent with AI, a life sciences organization can assess them on real-world work instead of giving them multiple-choice tests. Certification programs built on that kind of assessment are one option an organization can create while scaling adoption. The suggestion is Anthropic's and comes from its Enterprise AI Transformation Guide for Life Sciences.